A head of IT security at an engineering consultancy has inherited a Claude Enterprise account that someone else configured. He can see what each setting is, but he has no reference point for judging whether the choices match what Anthropic would advise.

The security center in Claude Enterprise supplies that reference. It compares an organization's Claude settings with Anthropic's recommended configuration, so he can measure the inherited setup against Anthropic's recommendations. As of Anthropic's changelog entry of December 16, 2026, the security center also shows the security controls for Claude in Excel, Word, PowerPoint, and Outlook, known together as Claude for Microsoft 365.

To view those Office controls next to the firm's other Claude settings, he goes to Organization settings > Security posture.